When Anthropic automatically disables a webhook endpoint, the explanation can be read through the Anthropic Terraform provider. No explanation is given for an endpoint that you turned off yourself or for one that is enabled, and in both situations the value is an empty string. The attribute holding this text is `disabled_reason`, found on each entry in `items` of the `anthropic_beta_organization_webhooks` data source.